# Decision guide: the thresholds in month-end-prep

The month-end-prep skill, part of Anthropic's Small Business plugin (GitHub repository anthropics/knowledge-work-plugins), gives Claude numeric tests for several decisions in a monthly close. Money thresholds are in the business's currency.

**Is this pair of transactions a suspicious duplicate?** Only if the amounts match within 0.01, the vendor or customer name matches, and the postings are within 5 calendar days. The user then rules the pair legitimate (a recurring weekly subscription, for instance) or a duplicate to void.

**Does an empty result prove there are no duplicates?** No. The window keeps recurring weekly bills from flooding the owner, yet it misses a real double payment three weeks apart. Claude reports the scope as "repeats within 5 days" and widens the window for a vendor the owner suspects.

**Is a receipt missing?** For an expense above 25 with no attached document, a file within ± 0.50 and 3 days earns "receipt on file"; otherwise the flag is "missing receipt". The user may supply the file or mark it "receipt not required".

**Is payroll out of line?** A gap above 0.50 between the ledger's payroll expense lines and net pay plus employer taxes plus contractor wages is a reconciliation item, usually a run posted to the wrong month or an unposted payroll journal.

**Which expenses enter the profit and loss (P&L) narrative?** Any line that moved more than 10% month over month or sits outside its normal range gets one sentence. These key expenses are the fourth of six parts, following the headline, revenue and gross margin and preceding the bottom line and a watch list of 1–3 items.

**How long is that narrative?** It aims for 150–250 words of plain English, with jargon such as "MoM" defined and a currency code such as AUD in the headline.